One category of data makes a bucket in your own cloud account a requirement of the Enterprise Frontier Safeguards (EFS) beta. It contains model reasoning along with prompts and responses, all encrypted in Anthropic's format, and owning the bucket does not make it readable to your team. Because customer-owned storage is required for it, Anthropic-managed storage is not the place where it is kept. The category is Sealed Safety Data.